A clinic network's Claude organization already has HIPAA readiness turned on and processes patient records. Its engineer, invited by a note-taking software vendor to apply for Enterprise Frontier Safeguards (EFS, in beta), expects the network's signed agreement with Anthropic on health data to clear the way. It doesn't. An organization with HIPAA readiness turned on can't get EFS. On Claude Platform, accepting the terms gives access to EFS only to organizations that don't process protected health information (PHI). A Business Associate Agreement (BAA) with Anthropic doesn't change that. This organization runs into both limits, through its HIPAA readiness setting and through the PHI that it processes. The engineer should check both points for an organization before applying from a vendor's link in the Verification Portal, Anthropic's site for applying to programs.